**Getting a second cluster to serve an existing MCP tunnel**

To have another cluster serve an MCP tunnel that already exists in Claude Enterprise, give it an IP allowlist entry and its outbound connections, along with the other Helm prerequisites. Settle the replica counts next, since the tunnel allows three tunnel clients at most in total. The deployment itself happens in a new directory and skips nothing: it is the complete Helm setup, whose instructions mark each step that differs for another install of an existing tunnel.